# Code review: a pull request that swaps the tracing package after the `anthropic` Python SDK 1.x bump

**The change under review.** An application traces HTTP with OpenTelemetry's `HTTPXClientInstrumentor`. After the move to `anthropic` Python SDK 1.x, Claude API calls stopped being traced. The author proposes replacing the instrumentation with a package whose name ends in `-httpx2`.

**Comment 1: the diagnosis is right.** SDK 1.x runs on `httpx2`, the maintained fork of `httpx`. Anything that observes or stubs traffic by patching `httpx` keeps importing cleanly yet no longer sees SDK requests, with no loud failure. That list covers `HTTPXClientInstrumentor`, Sentry's `httpx` integration, `respx`, `pytest-httpx` and `vcrpy`.

**Comment 2: please drop the new dependency.** Swapping in a `*-httpx2` instrumentation package is not the remedy, and a name like that must be confirmed as a real, populated release before anyone depends on it. The remedy is `httpx2.alias_httpx()`, called before the instrumentation library or `httpx` is imported.

**Comment 3: the alias suits this repository.** This is an application, and it relies on tooling that patches `httpx` itself. That is one of the cases where the process-wide alias is preferred to editing imports file by file; the other is an application sharing clients, transports or exception types between the SDK and other `httpx` code.

**Requested diff.** Open the entry point with these lines, above the tracing setup and every other import:

```python
import httpx2

httpx2.alias_httpx()

import httpx  # now the httpx2 module: httpx.Client is httpx2.Client
```

**Comment 4: position matters.** Should `httpx` or `httpcore` load first, the call raises `RuntimeError`. A second call after a successful one does nothing.